During a single Claude API request, the agentic loop may iterate after server tool calls, with the prefix growing along the way. To spare later iterations from reprocessing it, the API marks the server tool result with a breakpoint of its own. Code execution, web fetch and web search are examples of tools covered. Requests without prompt caching get none of this: the condition is one or more `cache_control` markers already present.